Cresta's platform for customer experience (CX) does three things, as Anthropic described it in October 2026. It powers AI agents that handle customer conversations on their own. It provides real-time guidance for the human agents who work alongside those AI agents. It also surfaces conversation intelligence, which shows the business where to improve. Through this platform Cresta sees customer interactions at volume.